A hotel chain routes all model traffic through a shared gateway that adjusts each request according to which model it names. A developer on the housekeeping-scheduler team cleans up their own code for Claude Opus 5.6, yet calls to `claude-opus-5-6` still fail.

The layer in the middle is a likely suspect. A framework or gateway that adapts requests by model ID can go wrong in two ways when its release doesn't recognize the Claude Opus 5.6 ID. It might reject the ID outright. It might also accept the call and send settings that Claude Opus 5.6 rejects, such as `temperature`, `top_p` or `top_k`, which can produce a 400 error even though the scheduler's code never set them. The developer should ask the gateway's owners to confirm that the deployed release recognizes the ID before migrating traffic.